Placement of the tool-call batching nudge for Claude Fable 5.1 follows one rule: it sits at the end of the current request. The nudge reads "First privately list what you need next; then request every item that doesn't depend on another's result in this one response." It is sent again each time tool results go back, directly after the user message holding them, as a turn-scoped system message. That is a `role: "system"` entry in `messages` with `clear_at: "next_user_message"`, a beta feature requiring the header `mid-conversation-system-clear-at-2026-08-21`.